**`anthropic-beta` on Claude Managed Agents endpoints**

`anthropic-beta` is a third required header for Claude Managed Agents, sent alongside `anthropic-version` and the API key. Its value is:

```
anthropic-beta: managed-agents-2026-04-01
```

The SDK attaches it without any extra code for every call under `client.beta.agents`, `client.beta.environments`, `client.beta.sessions`, `client.beta.vaults`, `client.beta.deployments` and `client.beta.deployment_runs`. Memory store endpoints are the exception: they take `agent-memory-2026-07-22` in its place, and a memory store request that carries both values returns a 400.